**How do I give Claude Haiku 5.5 an 8,000-token thinking budget like I did on Haiku 4.5?**

That form of the setting no longer works. Claude Haiku 5.5 returns a 400 error for `thinking: {"type": "enabled", "budget_tokens": N}` in a Messages API request. Switch the value to adaptive thinking:

```json
{
  "model": "claude-haiku-5-5",
  "max_tokens": 16000,
  "thinking": { "type": "adaptive" },
  "messages": [{ "role": "user", "content": "..." }]
}
```

Check your response parsing in the same change. A response is a list of content blocks, and code that treats the first block as the answer should pick blocks by their `type` field instead of by position. That fix also matters for requests that never set `thinking`, because Claude Haiku 5.5 runs those with adaptive thinking.